`anthropic-java` and `anthropic-java-bedrock` are the two `com.anthropic` artifacts that the Anthropic Java SDK needs for Amazon Bedrock's `bedrock-runtime` endpoint. Both stay on version 2.x. Gradle expresses this as `2.+`:

```groovy
implementation("com.anthropic:anthropic-java:2.+")
implementation("com.anthropic:anthropic-java-bedrock:2.+")
```

Maven expresses the same limit with the version range `[2.0.0,3.0.0)` on each dependency.